A team that depends on fast mode, Channels, or the `/import` and `/design-sync` commands in Claude Code will not find them on Microsoft Foundry. Its administrators get neither server-managed settings nor the analytics dashboard there, and the deprecated Advisor, which turns off starting in January 2027, is also unavailable. Features that need a claude.ai sign-in, such as Ultrareview or Remote Control, cannot be reached from a Foundry session either.